**Double-clicking with modifier keys in Claude's browser toolset**

To perform a double left-click in the Claude Messages API's browser toolset, the input states where to click in `target`, using either a viewport coordinate or an element reference (a `BrowserClickTarget`). Holding keys throughout the action is optional and is set with a chord in `modifiers`, such as "ctrl+shift", "cmd+alt" or "shift". Leaving out the optional `tab_id` sends the action to the active tab.

```json
{
  "target": { "type": "coordinate", "x": 300, "y": 150 },
  "modifiers": "ctrl+shift"
}
```

These fields form `BrowserDoubleClickInput`, the input of the `double_click` tool.